**I scaffolded a TypeScript project with `/new-sdk-app` and it has type errors. What should I check?**

The `/new-sdk-app` command belongs to the Agent SDK Development Plugin (agent-sdk-dev, in the anthropics/claude-plugins-official repository), which creates and verifies Claude Agent SDK applications. Its README points out that the command already runs type checking automatically when it creates a TypeScript project. If errors persist after creation, the README names two things to check. First, make sure the project is using the latest version of the Claude Agent SDK. Second, verify that your `tsconfig.json`, the TypeScript configuration file, matches the SDK's requirements. The README's best practices also recommend type checking TypeScript projects regularly with this command:

```bash
npx tsc --noEmit
```